**yolo-models (Ultralytics YOLO plugin)**

`yolo-models` is the model-selection skill in the Ultralytics YOLO plugin for Claude. It is for choosing or comparing Ultralytics models, either in Ultralytics Platform or in code. Its description covers picking a model family from YOLO26, YOLO11, YOLOv8, YOLO-World, YOLOE, SAM, SAM2, FastSAM, RT-DETR and YOLO-NAS. It also covers picking a model size, given as n, s, m, l or x.